Changing a route's scheme from `http://` to `https://` adds a requirement in a Claude Enterprise MCP tunnel. Routes are the named internal URLs of the servers behind the tunnel, such as `docs: http://docs-mcp.example.corp:8080`. Once such a URL starts with `https://`, the settings of the tunnel stack's proxy have to include one more thing. You have two options there: mount a file and give it as `ca_file`, or use `include_system_cas`.